**Up to 30 patch releases ahead**

Thirty patch releases beyond the version it passed is how far ahead Claude Desktop on 3P tolerates Claude Code in a Code session on an SSH host. Pre-release builds don't qualify, and neither do releases that require a newer Claude Desktop. Certain devices allow no margin, for example one where `sshHostProgramsPreinstalled` is `true`. The tolerance exists for the case where an organization's corporate launcher on the host, perhaps relying on a container image with Claude Code built in, has to run its own copy of Claude Code.